The `mount_path` field controls the location of a file resource, meaning a Files API upload attached to a Claude Managed Agents (beta) session. A value, when given, should be absolute, and it is rooted under `/mnt/session/uploads/`: `/data.csv` resolves to `/mnt/session/uploads/data.csv`. If the field is omitted, the file is named by its ID, at `/mnt/session/uploads/<file_id>`. Any parent directories in the path are created automatically. These two TypeScript `resources` entries show both cases:

```ts
resources: [
  // /mnt/session/uploads/data.csv
  { type: "file", file_id: file.id, mount_path: "/data.csv" },
  // /mnt/session/uploads/<file_id>
  { type: "file", file_id: other.id },
]
```